**Q: Who actually runs those Claude Community Events? I assumed Anthropic staff fly around and put them on.**

Claude Community Events are hosted around the world by Claude Community Ambassadors, the members of Anthropic's program for local community leaders. Ambassadors put on meetups, workshops and hackathons that bring together builders in their city. Anthropic supports them by covering event funding, providing ready-to-use content and swag, and promoting the events through Anthropic's own channels. So the person organizing a Claude Community Event in a given city is an Ambassador, with Anthropic paying for the event and supplying materials and promotion.